**Where would a change to a Bundle's GitHub repos show up afterward?**

*Our platform team updates Claude Tag Bundles from a script, and I want something to look at besides the current lists.*

Look in the Claude Tag Activity Feed. A Claude Tag Bundle gives Claude access to GitHub repositories wherever you attach the Bundle in Slack, and a change to those repositories records an event in the Activity Feed. To find which event that is, check the Claude Tag Activity Feed events reference. Reading the Bundle through the Claude Tag API gives you its write access list (`repositories`) and its read-only list (`read_only_repositories`) as they stand at that moment, while the feed event marks that a change happened. The Claude Tag API is in beta and is available to Claude Enterprise organizations only.